A health insurance payer that reviews prior authorization (PA) requests has to read clinical documentation, check medical necessity against coverage policies and write a decision with a rationale. Anthropic's repository anthropics/healthcare automates those steps with `prior-auth-review-skill`, kept under `plugins/healthcare/skills/prior-auth`. According to the README, what the skill produces is a draft recommendation that requires human review before it becomes final, and full responsibility for the final decision stays with the payer organization.